Owen runs support tooling for a bicycle-rental company. His agent has several tools, and he assumes he must wait for Claude's whole request, arguments included, before telling the customer what is happening.

Streaming on the Messages API removes that wait. In a streamed response, a tool call arrives with the tool's name first and then its input in pieces. It resembles a friend reading a phone number aloud: they first say whose number it is, then read a few digits at a time, then say they are done.

When Owen's Python loop sends its request with `client.messages.stream(...)`, the name comes in the `content_block_start` event, and the input follows in `content_block_delta` events. His screen can name the action from the first event while the input is still arriving.